**`client.messages.batches.create` for a multi-model eval (Python)**

`client.messages.batches.create` submits a Batch API batch from a `requests` list. Each entry holds a `custom_id`, the unique label used to match results, and a `params` object with the model, `max_tokens` and messages. Here `MODELS` lists the Claude models to compare, and `CASES` lists eval cases, each with an `id` and a `prompt`:

```python
batch = client.messages.batches.create(
    requests=[
        {
            "custom_id": f"{case['id']}_{model}",
            "params": {
                "model": model,
                "max_tokens": 1024,
                "messages": [{"role": "user", "content": case["prompt"]}],
            },
        }
        for model in MODELS
        for case in CASES
    ]
)
```